An `allowRead` path beneath a denied directory in Anthropic Sandbox Runtime (srt) is, on Linux, bound back over the tmpfs (temporary filesystem) mount that hides the directory. Each entry beneath it that the deny pattern matches keeps its own mask, however. Under a `/**` pattern that covers every entry there, so only what is created beneath the `allowRead` later is readable. An `allowRead` or `allowWrite` path is bound back only where it really is, so no directory shows under a second name inside the sandbox.